The `tool_use` block in a Claude API response holds two things an application needs: the name of the tool and a JSON object of arguments. The application extracts the arguments, runs the operation, and puts the output in a `tool_result` block on its next request. For a user-defined tool, the implementing code is never sent to Claude. The model receives the schema that the developer provided and the result that was returned, and nothing else about the tool.